**Q: I assumed the frontend needs the PKCE code verifier, since it's the one calling Zoom's authorize method. Doesn't the backend send it over?**

It doesn't. In the In-Client OAuth example from the partner-built Zoom plugin in Anthropic's knowledge-work-plugins repository, the code verifier is kept server-side only, stored in the session along with the state. The `/api/auth/challenge` endpoint returns just `codeChallenge` and `state`:

```javascript
// Store in session (server-side only)
req.session.codeVerifier = verifier;
req.session.state = state;

res.json({ codeChallenge: challenge, state });
```

Those two values are all that the frontend passes to `zoomSdk.authorize({ codeChallenge, state })`. The backend reads the verifier from the session later, when it exchanges the authorization code for tokens.